# The Vertex AI package in the Anthropic C# SDK: from first release to 1.0.0

Anthropic.Vertex is the package in the Anthropic C# SDK that lets a C# application use Claude through Vertex AI. Its history began on 2026-02-12, when version 0.0.1 added the Vertex provider. The releases that followed extended the package in three directions: location, authentication and API version.

Location came first. Version 0.2.0, released 2026-04-03, added support for the Vertex US multi-region endpoint. One week later, on 2026-04-10, version 0.3.0 added the Vertex EU region. An application pinned to 0.2.0 therefore has the US multi-region endpoint but predates the EU addition.

Authentication followed. Version 0.4.0, released 2026-05-05, gave the client three additions at once: Workload Identity Federation, interactive OAuth and auth profiles. A project that intends to use any of the three takes 0.4.0 as its lowest version of Anthropic.Vertex.

The move to a 1.x version number was tied to the API itself. Version 1.0.0, released 2026-10-21, added support for the new API version 2026-10-21, and the release marked that support as a breaking change. The API version identifier and the release date are the same string, 2026-10-21, which makes the pair easy to remember and also easy to confuse. One is the name of an API version, and the other is the day on which the package shipped. A team that crosses from any 0.x release of Anthropic.Vertex to 1.0.0 or later passes over this breaking change.